**My Go tool computes an integer. How does it reach Claude?**

*I planned a handler shaped like `func(input) int`. Will the tool runner in the Claude Go SDK take that?*

That shape doesn't match. A handler for the Go tool runner (beta) accepts a `context.Context` followed by your typed input struct, and it returns an `anthropic.BetaToolResultBlockParamContentUnion` together with an `error`. A number travels back as text, so format it as a string and place it in the `OfText` field:

```go
func(ctx context.Context, input CalculateSumInput) (anthropic.BetaToolResultBlockParamContentUnion, error) {
	return anthropic.BetaToolResultBlockParamContentUnion{
		OfText: &anthropic.BetaTextBlockParam{Text: fmt.Sprintf("%d", input.A+input.B)},
	}, nil
}
```

`CalculateSumInput` is the input struct, with `int` fields `A` and `B`. The `%d` verb turns their sum into text, and `nil` is the error value.